**We've got SCIM set up with our identity provider, but I'd like to send a few one-off Claude Enterprise invites through the API on the side. Possible?**

It isn't. A Claude Enterprise (claude.ai) organization whose identity provider provisions users automatically cannot create invites through the Admin API. The restriction covers both forms of automatic provisioning, JIT and SCIM, so your SCIM setup rules out `POST /v1/organizations/invites`.

What matters here is how the organization provisions its users, so adding scopes to your key won't change the result. An Enterprise Admin API key holding `write:members` and `write:rbac_groups` still can't create invites for an organization that provisions through JIT or SCIM.